"Sync" and "Configure files" are two icons available in a Claude project once a GitHub repository has been added through Claude's GitHub integration. The "Sync" icon brings the project's content up to the most up-to-date version of the codebase. The "Configure files" icon has a different role: it modifies which files and folders of the repository Claude analyzes.